**Q: What actually happens, step by step, once a skill from a mounted repo kicks in during a Claude Managed Agents turn?**

The agent reads first and then follows. The turn's first call to the built-in `read` tool opens the skill's `SKILL.md`, the instruction file under `.claude/skills/<name>/`, and the agent carries out those instructions instead of making up a process.

Take `cookbook-audit` from `anthropics/claude-cookbooks`, run with `claude-sonnet-5-5`. The agent reads `style_guide.md`, runs `validate_notebook.py` and scores the notebook against the rubric. Its `read` calls show `SKILL.md` first, next the reference file and script that the skill ships, and after those the repository files that the work touches. Repository skills require an Anthropic-hosted (`anthropic_cloud`) environment and the `managed-agents-2026-04-01` beta.